A release engineer at a logistics firm has been opening every plugin folder by hand to guess which ones will make it into claude.ai once the team's marketplace synchronizes. It takes an afternoon each time, and he still misses mistakes.

Validate Plugin Marketplace Repository, an endpoint of the Plugins API for Claude Enterprise organizations, answers those questions in one report. He calls `POST /v1/organizations/plugin_marketplaces/validate_repository` with the URL of the public GitHub repository, and the report covers three things:

- whether `marketplace.json` is well-formed,
- which plugins a synchronization would skip, and the reason for each,
- which plugins have warnings.

With that list he can fix the manifest first, then repair each plugin that would be skipped, then review the warnings, all before the marketplace is connected to claude.ai.